**Anthropic Go SDK 2.21.0: Project tags and Project reporting**

Version 2.21.0 of the Anthropic Go SDK (anthropic-sdk-go) was released on 2026-12-10 with four features. It added support for Project tags in the Admin API. The usage and cost reports gained filtering and grouping by claude.ai Project, and also filtering and grouping by Project tag. Beta telemetry destinations gained `delivery_health.traces`.